Injected text becomes dangerous when an agent has tools to carry it out, and a Claude Managed Agents session can have `bash` for running commands and `web_fetch` for fetching URLs. Skills from a mounted GitHub repository are one way such text can reach the agent. Two precautions follow. Limit mounts to trusted repositories, and when a repository accepts work from external contributors, review its skills before mounting it, which means auditing `.claude/skills/`.